Grant applications arrive at a community foundation as PDFs, and its lone developer has taught Claude to pull out budget tables, complete forms and combine attachments. He is stuck on the short blurb that tells Claude when those instructions apply.

The instructions form an Agent Skill on Claude Platform, and the blurb is the `description` in its `SKILL.md` frontmatter. An effective one has two parts: a list of capabilities, then a "Use when..." clause with triggers. Anthropic's example for PDF work suits his case:

```yaml
description: Extract text and tables from PDF files, fill forms, merge documents. Use when working with PDF files or when the user mentions PDFs, forms, or document extraction.
```

The first sentence says what the Skill does. The second names the situations and words that signal it, which Claude relies on when selecting among available Skills.